In a tabletop role-playing app, Claude acts as game master for sessions that last all evening, and dungeon maps are generated in the background. The long story gets summarized at the very moment a map is still being drawn.

The app uses async tools on a Claude Messages API message thread (beta, header `message-threads-2026-08-12`) and sends the `compact_20260112` edit, in the one form that compaction at a token threshold allows on a thread. When a call is still running at a `compaction` block, the next request drops `thread` but keeps the `compact_20260112` edit. It carries the full conversation: the messages before the block stay in, and the block is passed back after them.

Requests continue without `thread` until a later `compaction` block has a summary and no call is running at it. The next thread starts from that block alone.